Visual and formatting QC (quality control) is the fourth check in ib-check-deck, the investment banking deck checker in Anthropic's Pitch Agent plugin. Claude is told to run standard visual verification on each slide. The items to look for are missing chart source citations, missing axis labels, typography inconsistencies, number formatting drift, date format drift, and footnote and disclaimer gaps. The skill's example of number formatting drift is 1,000 versus 1K within the same deck.